**How Claude Code merges `sandbox.filesystem.allowWrite`**

`sandbox.filesystem.allowWrite` entries are merged across the settings files that a Claude Code session loads, and paths from `Edit(...)` allow rules that apply to the sandbox are added to them. A stricter setting can make Claude Code ignore the entries in a repository's settings. One example is `permissions.blockReadsOutsideWorkingDirectories` when it covers sandboxed commands, in which case the repository's `Edit(...)` rule paths are ignored too. Another is certain keys, or a read deny such as a `denyRead` entry, in managed settings or `--settings`.